The `build-agent` skill in Anthropic's Small Business plugin tells Claude, once a new skill has been written and tested, to add it to `smb-router` so that plain-English requests reach it. Claude also records the trigger phrases that the owner actually uses. When the task is a recurring one, Claude offers to schedule the new skill.